# Runbook: stop advisor charges on a Managed Agents agent

**Use this when** a Claude Managed Agents (beta) agent on the `multiagent_20261001` type should no longer consult its advisor, the second model that the session's primary thread asks for guidance.

**1. Confirm where the tokens go.** Advisor tokens are reported in the usage of each advisor thread and are included in the session's usage totals. They are billed at the rates of the advisor model. A session budget is charged for them at that model's list price.

**2. Check the agent's `multiagent.type`.** The next step assumes it is already `multiagent_20261001`.

**3. Send an agent update that disables the advisor explicitly.**

```json
{
  "multiagent": {
    "type": "multiagent_20261001",
    "advisor": { "type": "disabled" }
  }
}
```

You can skip `subagents` and `workflows`. On an agent of this type, a setting missing from an update stays as stored.

**4. Don't delete the key instead.** Removing `advisor` from your request body looks like removal but changes nothing: the stored advisor is kept, for the same reason the other two settings are. Only `{"type": "disabled"}` takes it off.

**If the agent is still on `coordinator`.** Don't send the body above as written. An update that switches an agent from `coordinator` to `multiagent_20261001` swaps out the entire `multiagent` block, and every omitted setting falls back to its default rather than its stored value. The body in step 3 would then also empty the agent's list of subagents. Treat the type change as a migration and send the whole block, including `subagents.predefined_agents`, in that one update.